The sales team at a roofing company says it received far fewer inquiries than Google Ads claims, and that many of the ones that arrived went nowhere. The office manager who handles the advertising cannot tell whether something is being counted twice, counted late, or simply attracting the wrong people.

Google Ads Optimizer, a Claude marketplace plugin made by Automations.app, includes a skill named `google-ads-conversion-qa` for such doubts. A conversion is an action that the advertiser counts as a result, such as an inquiry. The skill diagnoses inaccurate or missing Google Ads conversions, duplicate actions, tracking lag and poor lead quality.

The office manager's three suspicions all appear on that list: double counting corresponds to duplicate actions, late counting to tracking lag, and dead-end inquiries to poor lead quality. The plugin takes exports or authorized read-only reports as its input.